# Three pauses: when Anthropic waits for an Inference hooks verdict

Inference hooks let a Claude Enterprise organization, and only such an organization, place its own AI security server in the path of governed requests. The server is an HTTPS service that you build. Anthropic calls it with a signed `POST` and it replies with an allow or deny verdict. Each call carries a *frame*, and the frame's top-level `type` field tells you which moment it represents.

| Moment | `type` | Sent to |
| --- | --- | --- |
| Before inference starts, once per governed inference request | `"prompt"` | The server, for each governed inference request |
| After a model response contains tool calls, before any of them runs | `"tool_call"` | Organizations with **Validate tool calls** on |
| Before a file covered by a file check is stored | `"file"` | Organizations with **Check files** on |

At all three moments Anthropic holds off until the server responds or the verdict timeout elapses.

Consider an organization with **Validate tool calls** on and **Check files** off. A user asks a question, and the server gets a prompt frame whose `messages` array holds the transcript up to the current model call. If the model's response contains tool calls, a tool call frame arrives before any tool runs. No file frame is ever sent, because that setting is off.

An organization can receive some frames and not others, so server logic must not assume that every kind will arrive. It should also cope gracefully with a `type` value that it does not recognize.